A slow start, a sleeping machine, and a crash each got better handling in Claude Code v2.1.246. A newly launched process that was alive but not yet accepting connections was given about two minutes rather than 45 seconds. Sleep in the middle of startup led to one retry in place of a failure. A process that printed an error and died had its failure reported, with its first error line quoted. All three changes concerned the background service, the process behind Claude Code's terminal-free background sessions.